**Running the MCP Inspector under Compose with a stored, encrypted secrets file**

For a Docker Compose setup in which the MCP Inspector keeps its servers and encrypts its secrets, the service needs an image, a loopback port mapping, a data volume, an environment entry pointing to the key and a `secrets` list. Two top-level declarations complete it: the volume `mcp-inspector-data` and the secret `mcp_inspector_secret_key`, read from `${HOME}/.config/mcp-inspector/secret-key`.

```yaml
services:
  inspector:
    image: ghcr.io/modelcontextprotocol/inspector
    ports: ["127.0.0.1:6274:6274"]
    volumes: ["mcp-inspector-data:/home/node/.mcp-inspector"]
    environment:
      MCP_INSPECTOR_SECRET_KEY_FILE: /run/secrets/mcp_inspector_secret_key
    secrets: [mcp_inspector_secret_key]
secrets:
  mcp_inspector_secret_key:
    file: ${HOME}/.config/mcp-inspector/secret-key
volumes:
  mcp-inspector-data:
```